**Prebuilt workers and Claude Models on Google Cloud (Anthropic managed)**

Prebuilt environment workers, the processes that claim queued sessions and run an agent's tool calls, ship with the `ant` CLI and the Python, TypeScript, and Go SDKs. They are not used for Claude Managed Agents (beta) self-hosted sandboxes on Claude Models on Google Cloud (Anthropic managed). On that platform the worker is code you write, and it calls the Environments Work endpoints directly. The `ant` CLI or the SDK is still required on your own machine, where you create sessions and read queue stats.